To remember something like a shopper's shoe size across sessions, a commerce agent's memory store saves a key such as `shoe_size`, along with a short value, a category and the originating session. Other sample keys are `default_store` and `preferred_report_cadence`. The team fixes certain keys in advance for all users, and the extractor (the agent that reads conversations and records what it finds) discovers the remainder. This small typed record is what Anthropic's guide to the anatomy of effective commerce agents calls a fact.